**Tool-result clearing**

Tool-result clearing is a context engineering strategy aimed at the bloat that tool use itself creates. As an agent pulls in tools and calls them, the results pile up, and deciding how much of that output to keep becomes an increasingly important part of managing context. Clearing drops old results that can be fetched again, while the record that each call happened stays in place. Anthropic's API offers tool-result clearing as part of context editing.